**My remote task kicks off a workflow and also calls a couple of connectors. Since it all runs on the server, I can go offline, right?**

Both of those are reasons to stay connected. In a Claude Desktop SSH session, Claude Code runs on the remote machine, but some features can still fail without Desktop. A new workflow can fail while Desktop is disconnected. Calls to connectors from your Claude account usually go through Desktop, so they can fail too once the connection is gone. If the task starts a workflow or calls a connector, keep Claude Desktop connected to the remote machine while it runs instead of closing your laptop or quitting the app.